An engineering manager has a backlog of jobs nobody wants to hand to an AI model, because someone would have to babysit it the whole way: a change touching many files, a bug with no clear cause, a review of an entire service.

Anthropic said in April 2026 that Claude Opus 4.7 performs better on long-running tasks than prior models. According to the company, that makes it a good fit for tasks where supervision used to be the bottleneck, and it named complex multi-file changes, ambiguous debugging, code review across a service and multi-step agentic work. The manager's three jobs all appear in that list.

To try them in Claude Code, Anthropic recommended keeping effort at xhigh, the default level for Opus 4.7 between high and max, and seeing how far the first turn goes when the task is specified up front.